`requires_action`, the stop reason for a session paused on a tool call, doesn't always call for a response from your code on a self-hosted Claude Managed Agents server. Workers run tools such as `bash`, and those calls normally cause no pause. If about 3 minutes pass with no worker taking the call, the session pauses until a worker returns the result. Leave the event stream open. The turn picks up again once a worker runs the call.